Reviewing a Claude API request that manages a long transcript, you can identify the feature by matching the type to its beta. If the goal is to prune, meaning old tool results or thinking blocks are deleted, the feature is context editing: expect `clear_tool_uses_20250919` or `clear_thinking_20251015` together with the beta `context-management-2025-06-27`. If the goal is a summary, the feature is compaction, which is separate. Its beta is `compact-2026-01-12` and its type is `compact_20260112`, which should not be treated as a third context editing strategy.